**Will extending our retention period bring back expired local transcripts?**

*Some transcripts from sessions on our users' machines aged out of the Claude Compliance API. If an admin lengthens the setting now, do they reappear?*

They don't. Lengthening a custom conversation retention period doesn't restore transcripts that already expired.

Local session transcripts follow one of three horizons:

- 6 years by default, under Anthropic's control.
- Your organization's custom conversation retention period, when a finite one is set. It applies even when it's shorter than 6 years.
- 30 days in organizations with HIPAA readiness enabled.

For any transcript you must keep past its period, export it to your own archive before it expires.